`get_futures_bars`, `get_futures_depth`, `get_futures_footprint` and `get_futures_instruments` are futures tools included in the Webull plugin for Claude. Webull's entry in the Claude marketplace on claude.com lists them among its tools, and it names futures data as something a user with a connected Webull account can ask about without leaving the chat.

```
get_futures_bars
get_futures_depth
get_futures_footprint
get_futures_instruments
```